A network administrator, Olu, has locked down outbound traffic on the agent host. A developer then enables web search for a research agent, and Olu assumes his firewall will cover it.

It will not. In Claude Managed Agents, MCP servers, web search and web fetch run on Anthropic's side. The README of the `openshell-policy` quickstart in Anthropic's claude-quickstarts repository notes that neither the signed ceiling (the cap on a sandbox's network access) nor the operator's firewall limits them.

The quickstart handles this at admission instead. A session that has any of these tools is refused unless its profile, the definition of that kind of agent, accepts them; `agentpolicy.yaml` sets what each profile admits. The check runs when a work item arrives and looks at the agent as the API reports it. Per the README's status table, this check had been exercised by tests only.